**Decision guide: will Claude API citations work for your material?**

Citations in the Claude API add quotes, and the position of each quote, to Claude's answers about your documents. Start by asking whether people need to see where an answer came from. If a customer will want to verify a returns rule against the policy itself, use citations. Then check what form your material takes.

**Plain text.** Citations work, and each one locates its quote by character position.

**A PDF that contains text.** Citations work, and the location is given in pages through `start_page_number` and `end_page_number`. Page counting begins at 1, and the end number is one past the last page of the quote. A quote found entirely on page 3 has an `end_page_number` of 4.

**A file uploaded with the Files API.** Citations work for these files too.

**Results from a search your app runs.** These go in search result blocks, and citations work there as well.

**An image, or a picture inside a PDF.** Claude can't cite it, because only text in a document's `source` field is citable.

**A scanned PDF with no text in it.** Claude can answer questions about it but can't cite it, even with citations enabled. If a store supplies a scanned warranty, customers still get answers, but those answers carry no quotes to check.

**Information placed in the `title` field.** Claude reads a document block's title, yet it can't cite it. A rule that should be quotable belongs in the text of `source`.